`ant beta:organization:analytics:usage list` and `ant beta:organization:analytics:cost list` are the `ant` CLI commands for usage and cost analytics, a beta resource of the Claude Admin API. Usage maps to `/v1/organizations/analytics/usage` and to `client.beta.organization.analytics.usage.list` in the Python SDK. Cost maps to `/v1/organizations/analytics/cost` and to `client.beta.organization.analytics.cost.list`. The resource serves Console and Claude Enterprise organizations alike, and it is separate from the Claude Enterprise Analytics API even though both share the `.analytics` accessor.

```bash
ant beta:organization:analytics:usage list
ant beta:organization:analytics:cost list
```